**I've picked my task for the end-to-end 4D workflow exercise. What should I be writing down while I work with the AI?**

Part II of that exercise in Claude Academy's AI Fluency for K-12 Educators course has you take notes as you go. Record what you asked AI to do, how you framed the request, and whether you revised your prompt. Note what the output got right, along with anything wrong, thin, or missing. Log what you kept, changed, or threw out, and give your reasons. Capture what you added that only you could provide. These notes feed the Part III debrief, where you reflect on the four Ds: Delegation, Description, Discernment, and Diligence.